A backend that needs to know how long its Zoom token will last reads `expires_in`, which is 3600 seconds, or one hour, in the documented example. The scopes arrive in `scope`, separated by spaces:

```json
"scope": "meeting:read meeting:write user:read"
```

The same JSON object carries the token itself in `access_token`, the value "bearer" in `token_type`, and "https://api.zoom.us" in `api_url`. Together these five fields form the Server-to-Server OAuth token response in the partner-built Zoom plugin's authentication-flows guide.